Amara built a budget calculator in one conversation in March and refined it in another in May. The March chat is about to expire, and she asks whether the calculator goes with it.

In Claude Desktop on third-party (3P) 20.3155.0 or later, it stays. When another chat has also changed a live artifact (interactive page), design, or deck, automatic deletion removes it only with the last of those chats, or later if it's still in use. Before 20.10192.0, a change made in a task or a Code session doesn't keep the artifact.

If Amara deletes the March chat herself, an artifact that another chat, a task, or a Code session has also changed stays. That protection isn't permanent in her case: because another chat changed the calculator, automatic deletion can still delete it with the last of those chats.